While speeding up a warehouse inventory agent on the Claude API, an engineer ran short of budget and left two ideas out of the sets of changes he tested together. A third idea was only sized from logs and never scored for quality. He wonders whether all three are lost.

They get a turn near the end of a measured latency search, the staged comparison of many changes on an eval. That stage has passes that remove each kept change from a chosen result once. In those same passes, he also adds once each change left out of the combinations (the sets switched on together) and each change that hasn't yet met the eval.

An addition that helps goes into the result. The check then repeats once on the new result. His log-sized idea, which had shown seconds only, meets the eval this way.